**Q: When payroll jumps compared with last period, does the payroll-prep skill explain why?**

It does for moves over 10%. The run sheet of the payroll-prep skill, in Anthropic's Small Business plugin, has a variance line, and any move over 10% from the prior pay period gets one sentence naming the driver of the change. The skill's sample wording is:

> Up USD 880 from last period. Dee's first full week accounts for USD 640 of it; the rest is Marcus's overtime on the Maple St callback.

One condition applies: if the driver cannot be identified from the data, the skill tells Claude to say that instead of offering a theory.